Firecrawl began moving work from its own Claude-powered bot to Claude Tag, Anthropic's agent for team channels, in late June 2026, one workflow at a time. Claude Tag reads the whole Slack thread and posts its work back into it, which the in-house bot couldn't do. Firecrawl also doesn't have to maintain the sandboxes Claude Tag runs in. At the time of Anthropic's case study, the company kept its own bot only for jobs wired into its support system.